**Measuring OTPS from call timings**

Output tokens per second (OTPS) is the rate at which a Claude model generates its response. It can be estimated by fitting each Claude API call's seconds against its output tokens. The additional time per extra token gives OTPS, and the remainder is the fixed time every call takes, roughly time to first token (TTFT) plus network time. With a fit where a call's seconds equal `a` plus `b` per 100 output tokens, Python gives:

```python
otps = round(100 / b)
from_calls = calls * a         # seconds per task from fixed call time
from_tokens = out * b / 100    # seconds per task from output tokens
```

Here `calls` and `out` are calls and output tokens per task.